**I thought that an MCP tunnel route is defined once and every host picks it up. Is that true for the authorization server route in Claude Enterprise?**

No. Follow the steps for adding the route on each cluster or host that runs the tunnel stack. If Argo CD deploys the stack, switch off automated sync while you work through them.

The proxy's server certificate also needs a check, because a route named `auth` brings a new tunnel hostname such as `auth.abc123.tunnel.anthropic.com`. A wildcard certificate, like the one that the setup component provides, already covers it. For any other kind of certificate, renew it with one that covers the new hostname too. Then apply the change to the running tunnel stack.